**Q: I've been POSTing a JSON body to get Claude usage reports. Is that the right shape for the request?**

No. Requests to the Usage & Cost Admin API are HTTP GET requests, and options travel as query parameters. The base URL is `https://api.anthropic.com/v1/organizations`. Send three headers: `anthropic-version: 2023-06-01`, `x-api-key` holding your Admin API key (format `sk-ant-admin...`), and `Content-Type: application/json`.

In Python with `requests`:

```python
import os
import requests

base_url = "https://api.anthropic.com/v1/organizations"
headers = {
    "anthropic-version": "2023-06-01",
    "x-api-key": os.getenv("ANTHROPIC_ADMIN_API_KEY"),
    "Content-Type": "application/json",
}

def make_request(endpoint, params):
    url = f"{base_url}/{endpoint}"
    response = requests.get(url, headers=headers, params=params, timeout=30)
    response.raise_for_status()
    return response.json()
```

Pass an endpoint such as `usage_report/messages` and a dictionary of options as `params`.